A reviewer of a proposed handbook edit receives a report that starts with the diff. A cross-reference table follows, naming each handbook section, how it references the changed text, whether it is still accurate and the fix needed. A second table lists each state, its current supplement, its status afterward (still valid, obsolete or needs update) and the action (none, update or new supplement needed). A promise check and a ready-to-publish checklist close the report. This is the output template of `handbook-updates` in Anthropic's employment-legal plugin.